# Worked example: an afternoon beside a /steward watch

Priya has an open GitHub pull request and a Claude Code terminal session (v2.1.333 or later) in auto mode, the permission mode for unattended work. She types `/steward`, which skips the review and starts a watch, meaning Claude keeps working on the pull request's checks and comments.

**She looks at the limits.** Typing `/ship terms` shows them. When Claude acts without a message from her, its `gh` and `git` commands come from a short list, and tools that the watch doesn't need, such as connectors, `WebFetch` and `WebSearch`, are refused.

**She thinks before asking a question.** If she types a message while Claude is idle, the limits are off while Claude answers it, and also while Claude handles a background task's result that arrives in that time. Since she's in auto mode, Claude may then be allowed to merge.

**She starts her next change elsewhere.** Checking out another branch or changing git's settings would end the watch. So would `/clear`, `/resume`, `/branch`, another watch, a `/loop` with a task, the session ending, or plan mode being on when Claude next checks the pull request. She opens a second session in a second clone.

**She keeps her hands off `Esc` and `Ctrl+C`.** One press, at the prompt or while Claude works, can end the watch with no confirmation. Stopping Claude in the Desktop app can do the same.

**She stops it deliberately.** A reviewer asks her to pause while Claude is mid-turn. In the watch's session she types:

```text
/ship stop
```

By itself, that lets the current turn finish, and its pushes and posts would still land on the pull request. She presses `Esc` to stop the turn too.